# Reference card: what must be true before you remove something in EFS

Platforms that offer Enterprise Frontier Safeguards (EFS) to customers on Claude Platform sometimes fix a problem by removing an object. Check the condition before each action, and finish the follow-up.

| Action | Condition | Follow-up |
| --- | --- | --- |
| Delete an external key after `key_profile_mismatch` | Its `user_profile_id` is wrong or missing, and no workspace uses the key. | Add the customer's key again. |
| Delete a bucket's registration | Activation is refused after you deleted the customer's user profile. | Register again with the current user profile and a new bucket name. |
| Remove a mark made under only the zero data retention (ZDR) terms | Organization setup is finished, the account team has confirmed, and ZDR requests are paused or on 30-day retention. | Mark the customer again and check their status. |

**Keys.** The error appears when you attach a customer's key. In SDK code, the field is `userProfileId` in Java, `userProfileID` in PHP, and `UserProfileID` in C# and Go.

**Buckets.** The customer has work to do too. Give them the new file and commands from **Finish setup**.

**Marks.** A mark records that a customer is eligible. Replacing a ZDR-era mark ends that customer's ZDR, which is why the order is strict. Finish setting up your organization, including the EFS terms, then ask your Anthropic account team whether you can mark this customer for EFS, and wait for the reply before touching the customer's requests or the mark. After the new mark, move their requests to a workspace with EFS on only once Anthropic approves the user profile.